**Q: Is `grounding.py` where the commerce-agents shopping agent keeps the `storefront_data` fence? That's where I expected it.**

No, the fence is elsewhere. In the `shopping_agent` package of Anthropic's anthropics/commerce-agents repository, `fencing.py` and `memory.py` hold the `storefront_data` fence and the extraction prompt. `grounding.py` holds something different: the policy, order and catalog grounding rules, which are for the earlier models.

Grounding also shows up in one other module. The grounding lexicons are part of `ShoppingAgentConfig` in `config.py`, the configuration object that each deployment constructs. All of these files are in `shopping-agent/core`, which contains what the shopping agent's three runtime paths share.